An application that propagates traces with B3, or any other non-W3C format, needs an extra step to link Claude API spans to its OpenTelemetry traces through the Anthropic SDK. The SDK relies on the application's own propagator to produce `traceparent`, the header from which the API takes trace context, and the application's sampler decides the sampled flag in it. The step is to also register the W3C trace context propagator alongside the existing one.